**`beta_agent_toolset(env)` and the other worker-supplied toolsets**

`beta_agent_toolset(env)` is one of three ways in which a worker supplies built-in tools to a `self_hosted` Claude Managed Agents (beta) environment. The worker is the process you run to poll for work and execute tools. The other two ways are the default set of the SDK's `EnvironmentWorker` and the fixed set of the `ant` CLI. A `cloud` environment gets its built-in tools differently, via `agent_toolset_20260401`.